`user-profiles-billing-2026-10-01` belongs on Claude API requests that send `billing_policy`, and only those requests need it. It is the beta header of Linked billing, the Claude Platform OAuth feature in which customers link their organizations to an app so that the app can bill requests to them. Linked billing is available on the Claude API in beta. A request without `billing_policy` can leave the header off.